Get Tunnel is an endpoint of Anthropic's Admin API, called as `GET /v1/organizations/tunnels/{tunnel_id}`. Given the ID of one MCP tunnel, it retrieves that single tunnel from the caller's organization. The endpoint is deprecated: Anthropic will remove it after a migration window, and its successor is `/v1/tunnels` on the Claude API. Code that already calls Get Tunnel keeps working only while that window is open.